`/law-student:cold-call-prep`, in the Law Student plugin of Anthropic's anthropics/claude-for-legal repository, tells Claude where to send someone when a student's question turns out to concern a real legal situation. The person needs an actual lawyer, and the skill names four routes: legal aid, the school's clinic, a lawyer referral service, or a private attorney if there's money. For the referral service it points to the jurisdiction's bar association, law society or legal aid body.